During an on-call shift, Mei needs one command she can paste into a runbook: something that shows what an agent recently wrote, changed or deleted in its saved notes. Her company uses Claude through Amazon Bedrock.

List Memory Versions, a beta endpoint of the Claude API, returns the version history of a memory store. On Amazon Bedrock the complete curl call is:

```bash
curl https://bedrock.$AWS_REGION.amazonaws.com/anthropic/v1/memory_stores/$MEMORY_STORE_ID/memory_versions \
    -H 'anthropic-version: 2026-10-21' \
    -H 'anthropic-beta: managed-agents-2026-04-01' \
    --aws-sigv4 "aws:amz:$AWS_REGION:bedrock" \
    --user "$AWS_ACCESS_KEY_ID:$AWS_SECRET_ACCESS_KEY" \
    -H "x-amz-security-token: $AWS_SESSION_TOKEN"
```

Her runbook has to set five variables first: `AWS_REGION`, `MEMORY_STORE_ID` (a `memstore_...` value), `AWS_ACCESS_KEY_ID`, `AWS_SECRET_ACCESS_KEY` and `AWS_SESSION_TOKEN`. The command sends two Anthropic headers, signs the request with AWS Signature Version 4, and passes the session token as a header. With no query parameters, a page holds up to the default of 20 versions.